**We're switching our Claude Enterprise org to just-in-time provisioning next quarter. I figured only SCIM conflicts with API invites, so our invite script should survive the move, right?**

It won't. The restriction covers both forms of automatic provisioning by an identity provider: JIT (just-in-time) as well as SCIM. A Claude Enterprise organization whose identity provider provisions users automatically by either method cannot create invites through the Admin API, so `POST /v1/organizations/invites` stops being available to your script once JIT is in place. Plan to retire the invite step as part of the migration, since from that point the identity provider is what provisions your users.